**Q: Writing a Go client for Claude Opus 5.6. Which parts of a request have to stay identical from one turn to the next, and why?**

Everything that precedes a thinking block you send back: the `System` prompt, the `Tools`, and the earlier messages. (Those are the Go and C# field names. The JSON names are `system` and `tools`, and Ruby uses `system_`.) Claude Opus 5.6 binds each `thinking` block to the content in front of it. When the block comes back in a later Messages API request, the Claude API runs a prefix check, which confirms that none of those three parts has changed. By default, a mismatch returns a "bound to a different conversation" 400 error. So build conversations as append-only: new content goes at the end, and what was already sent stays as it was.